**Q: A colleague told me Anthropic trains Claude on university data without asking. True?**

That conflicts with what Anthropic states on its higher education page. There Anthropic says it only uses data to train or improve its models when it is given permission; one wording is "We only use data to improve our models when you give permission." The same page makes two related statements. Anthropic says Claude meets the compliance requirements that higher education institutions have for student data, and it says its security standards are designed to meet institutional compliance needs.